**`pids.peak` and `pids.current` for Claude Code runner sizing**

`pids.peak`, in a Claude Code self-hosted runner's cgroup directory, gives a session's process and thread peak. Run one session through a representative build and read the file after the build finishes. Some directories have no `pids.peak`. In that case, read `pids.current` once a second while the build runs and keep the highest value, treating it as a low estimate because a peak between two reads goes unseen. The runner executes cloud sessions for a self-hosted environment, which is in public beta on Team and Enterprise plans.